**Q: I upgraded Anthropic Sandbox Runtime (srt) on Windows, and now it says the sandbox was set up by a different release. I have to uninstall and start over, right?**

Nothing has to be uninstalled. Run the install once more, which costs one UAC prompt and upgrades the existing install in place:

```powershell
npx @anthropic-ai/sandbox-runtime windows-install
```

The install records a setup version. The release that keeps write grants on project directories between sessions raised that version from 2 to 3, and this re-run is the only reinstall it asks for. Until you do it, `initialize()` and `checkDependencies()` report that the sandbox was set up by a different release and tell you to re-run the install. In that state nothing is granted and nothing is run.